To find out how a plugin submission to Anthropic's directory is progressing, or why its latest version hasn't gone live, use the developer portal at claude.ai/directory/manage. Select the plugin under **Submissions**, and its page explains what is keeping the newest version from being live. For a commit-by-commit record of what was scanned and how the checks turned out, look at the **Versions** tab.